**Q: I've built on the Zoom Video SDK before, and I remember caps of two 720p subscriptions and two share subscriptions. Does the Zoom plugin's Windows rendering example back that up?**

It does. The example, part of the Video SDK skill in the Zoom plugin (anthropics/knowledge-work-plugins), describes both caps through the fail reasons passed to the `onVideoCanvasSubscribeFail` delegate callback. Reason 2, HasSubscribeTwo720P, reflects a maximum of two 720p subscriptions. Reason 4, HasSubscribeTwoShare, reflects a maximum of two share subscriptions. A related code is reason 1, HasSubscribe1080POr720P, which means an HD subscription at 1080p or 720p already exists. The sample handler prints "Already have a 1080p/720p subscription" for that case.